A university is opening its admissions chatbot to one faculty after another during a single morning. The engineer knows the organization's token rate limits on the Claude API and wants to know what ceiling applies partway through the rollout.

That ceiling is the ramp limit, a cap on how fast token usage on a model can grow. It equals the organization's highest per-minute usage of the model in the recent past, plus an increment called a step. In any minute, usage can go up to one step above that peak. Successful usage sets a higher peak, which lifts the ramp limit in turn.

The climb ends at the organization's rate limit, where the ramp limit stops rising. For Claude Sonnet 5.6 on the Start tier, the standard input rate limit is 2,000,000 tokens per minute, shared with Claude Sonnet 5.5. The step varies by model and can change.